A corporate legal manager at a retail chain had two jobs due on Friday: research a point of Japanese law, then turn the result into a short report for the board and a revised internal rule for store staff. He wanted to avoid copying findings from one tool into another.

Legal Brain Agent, a legal research plugin on the Claude marketplace, covers the second step as well as the first. Its listing says that, based on the agent's answers, users can draft practical documents directly within Claude. The examples given are legal documents, reports for executives, negotiation materials and internal regulations. So he could get the agent's cited answer and then write both the board report and the staff rule from it within Claude. Use requires a paid Legal Brain Agent contract.